**Q: What does Vapi actually do? I saw the name in a Claude customer case study.**

Vapi is a North American software startup whose enterprise platform lets teams build, deploy and manage AI voice agents. These agents handle real customer calls without a human on the line. The platform is API-native and exposes more than a dozen configuration points, ranging from audio ingestion and endpointing to tool-call structure and fallback logic. The Claude case study ties that depth to how much customers differ. A healthcare company with strict data residency requirements handling 250,000 monthly patient calls and a labor marketplace screening 50,000 applicants a month have almost nothing in common architecturally, yet both run on Vapi.